`/law-student:cold-call-prep` is a skill in the Law Student plugin, which Anthropic publishes in its GitHub repository anthropics/claude-for-legal. It prepares a law student for a cold-call, meaning the moment a professor calls on a student in class to answer questions about an assigned case. The skill predicts the questions the professor is likely to ask, drills the student on them Socratically (by questioning rather than handing over answers), and flags where the student is shaky so they know what to re-read before class.

```
/law-student:cold-call-prep
```